**Glossary: terms in Anthropic's Haiku and Opus advisor prompts**

These terms belong to the advisor tool (beta, type `advisor_20260301`), where an executor model consults a stronger advisor model mid-task.

**Haiku coding block.** One system prompt block for a Claude Haiku 4.5 executor on predominantly coding or write-task work. It covers call timing and how to treat advice, asks for a consult on design, architecture, and risk questions where no file is touched, and ends with the Hard rule.

**Opus checkpoint block.** A two-part addition for an Opus executor observed under-calling, never a default. Part one says to call the advisor first on design, architecture, and risk questions when the reply would be analysis or a recommendation with no other tool calls; simple factual lookups and arithmetic are answered directly. Part two is the Hard rule.

**Hard rule.** Identical in both blocks: "your first write_file, edit_file, or state-changing bash call on a task must be preceded by an advisor call in the same or an earlier turn. Read-only orientation commands (ls, cat, grep, find) are not state-changing. This is a checkpoint, not a difficulty judgment. It applies to one-line edits too."

**Orientation.** In the Haiku block: finding files, fetching a source, seeing what's there. It precedes the consult.

**Substantive work.** Writing, editing, declaring an answer. It follows the consult. Tasks longer than a few steps get at least one consult before committing to an approach and one before declaring done; short reactive tasks need no repeated calls.

**Stuck.** Recurring errors, an approach not converging, or results that don't fit. This triggers a consult, as does considering a new approach.

**Durable deliverable.** Work written, saved, or committed before the completion consult, so it persists if the session ends during that call.